A Python process that wakes on a webhook to serve a self-hosted Claude Managed Agents environment needs two values at startup: the environment's ID (`env_...`) and the environment key (`sk-ant-oat01-...`) that authenticates it. They come from the variables `ANTHROPIC_ENVIRONMENT_ID` and `ANTHROPIC_ENVIRONMENT_KEY`. Authentication is set up by passing the key to the async SDK client through the `auth_token` parameter of `anthropic.AsyncAnthropic`.

```python
environment_id = os.environ["ANTHROPIC_ENVIRONMENT_ID"]
environment_key = os.environ["ANTHROPIC_ENVIRONMENT_KEY"]
client = anthropic.AsyncAnthropic(auth_token=environment_key)
```